**Our deploy role already calls Claude Platform on AWS fine with SigV4. If it starts minting short-term API keys, its policy can stay untouched, right?**

Not necessarily; check for one more action. The principal whose AWS credentials generate a short-term API key needs the permissions for API key authentication, and those go one step beyond SigV4 signing.

First, it needs the same IAM permissions as a principal that signs requests with SigV4. These include `aws-external-anthropic:CreateInference` on your workspace and two STS actions, `sts:GetWebIdentityToken` and `sts:TagGetWebIdentityToken`. A role that already makes signed calls successfully should have those.

Second, it needs `aws-external-anthropic:CallWithBearerToken`, the action that allows a principal to use API key authentication on Claude Platform on AWS. Add that action to the deploy role's policy if it's missing.